Gross margins, net revenue retention, payback periods and, if available, LTV/CAC (lifetime value of a customer relative to the cost of acquiring one) are the unit economics to identify for a company under study. How it reaches customers is recorded as its go-to-market: the distribution model, customer acquisition strategy, length of the sales cycle, and direct sales versus channel partners. The initiating-coverage skill in Anthropic's GitHub repository anthropics/financial-services places both in Step 2, Business Model Analysis, of its company research task.